A lost-and-found service for an airport is written with `asyncio`, and its developer has been pushing each Claude call onto a helper thread so other work keeps moving. She would like to delete that wrapper.

The Anthropic Python SDK has a native async client. `AsyncAnthropic` replaces `Anthropic`, `messages.create` takes the same arguments, and the call is awaited inside a coroutine:

```python
import asyncio
from anthropic import AsyncAnthropic

client = AsyncAnthropic()


async def main() -> None:
    message = await client.messages.create(
        max_tokens=1024,
        messages=[{"role": "user", "content": "Describe a lost blue umbrella."}],
        model="claude-opus-5-6",
    )
    print(message.content)


asyncio.run(main())
```

Her existing `max_tokens`, `messages` and `model` values carry over unchanged. The edits are the class name, the `await` keyword, the `async def main() -> None:` wrapper and `asyncio.run(main())` to start it.